**When a tool returns an image, what does an Inference hooks server see?**

It sees a placeholder marker where the image was. Anthropic delivers tool output to the allow or deny server of a Claude Enterprise organization as text, with newlines joining the parts and no raw bytes at all. Next to that `content`, the server finds a failure flag (`is_error`), a pointer to the originating call's `id` (`tool_use_id`), and `tool_name`, which spares a policy from searching backward for the `tool_use` block to learn which tool ran. All of this makes up the `tool_result` block.